A graduate student is building a tool to transcribe her lab's weekly Zoom seminar. The Zoom library now starts on her Linux machine and she has a signed credential in hand, but she does not know where to submit it or how she will hear back.

The credential is the JWT token, used for SDK authentication. The "Transcription Bot (Linux)" guide in the partner-built Zoom plugin for Claude authenticates the Zoom Meeting SDK for Linux like this:

```cpp
AuthContext auth_ctx;
auth_ctx.jwt_token = jwt_token_from_step1;

IAuthService* auth_service;
CreateAuthService(&auth_service);
auth_service->SetEvent(new MyAuthDelegate());
auth_service->SDKAuth(auth_ctx);
```

The token goes into `jwt_token` on an `AuthContext`. `CreateAuthService(&auth_service)` creates the `IAuthService`. `SetEvent` registers a delegate, here `MyAuthDelegate`, a class derived from `IAuthServiceEvent`, and `SDKAuth(auth_ctx)` submits the credential. The answer arrives in the delegate's `onAuthenticationReturn` callback, where the guide's bot checks for `AUTHRET_SUCCESS`.